**Can I let Claude make a hard work choice for me?**

*I've gone back and forth on a lab decision for weeks. Honestly, I'd like to describe it to Claude and do whatever it says. Good idea?*

Claude Academy's AI Fluency for Scientists (beta) course advises a different role for the AI. Lesson 19, a 5-minute lesson titled "Use AI to model decisions, not to decide," says that when you face a choice, the AI should model it and you should make it. Modeling means laying out a table of the criteria, the weight each criterion carries, and a score for every option. Working this way puts the AI to use while control of the decision stays with you.